Getting an agent 70% of the way there is often treated as a great result across the industry, in the observation of Chase Adams. He parts ways with that standard for focused products whose users care about correctness, because keeping them on the rails takes far more complexity than a generic harness reveals. Adams also believes that sufficiently good future agents will not need most of his team's current work. He leads AI engineering as a VP at Rocket Money, which built the Rowan assistant on Claude.